`greenhouse` is what a plant nursery's developer called the Kubernetes install that connects a watering-schedule assistant, but every command for swapping its credential mentions a different name.

The steps for replacing a Claude Enterprise MCP tunnel's connect token rest on defaults that hold unless a step says otherwise. Helm commands use `values.yaml` and the name `mcp-tunnel`. Docker Compose commands run in the install's deployment directory. An install with another install name uses that name in place of `mcp-tunnel` in each of its steps and commands, including those on linked pages.

The check of which Secret each pod reads therefore changes in both the namespace and the label:

```bash
kubectl -n greenhouse get pods -l app.kubernetes.io/instance=greenhouse,app.kubernetes.io/component=gateway \
  -o jsonpath='{..env[?(@.name=="TUNNEL_TOKEN")].valueFrom.secretKeyRef.name}'
```

The same substitution applies when the developer follows a link to the instructions for applying a change.